A parking-permit assistant for a small city is written in Java, and its developer is about to drop the Anthropic Java SDK for raw HTTP because three requests don't fit the typed builders. The SDK has a separate mechanism for each of those cases.

- **A parameter with no builder method.** `putAdditionalHeader()`, `putAdditionalQueryParam()` and `putAdditionalBodyProperty()` on a params builder add undocumented parameters. For security reasons, give them trusted input data only.
- **A documented JSON body parameter that needs an undocumented or unsupported value.** Pass a `JsonValue`, the SDK's raw JSON type, to that parameter's builder method. On a Messages request, `model`, `maxTokens` and a non-null `thinking` are excluded.
- **A required body parameter that must be absent.** Pass `JsonMissing.of()` to its builder method. Only some required parameters can be dropped this way.

One builder line for each, in the same order:

```java
.putAdditionalBodyProperty("secretProperty", JsonValue.from("42"))
.stopSequences(JsonValue.from("STOP"))
.messages(JsonMissing.of())
```